`GET /v1/compliance/apps/sessions/remote` lists remote sessions (sessions in the cloud) in the Claude Compliance API. Use it after a `Remote session not found.` 404 to confirm the session ID and its `status`. If the session is `pending`, retry after it leaves that status. If it no longer appears, it has been deleted and its transcript is not retrievable.